An IT administrator at a small game studio is helping an artist-programmer on Windows whose tool connection in Claude Code misbehaves. A forum post told them to open a file in the home folder written with a tilde, and neither of them can find it.

The file is `~/.claude.json`, where Claude Code saves MCP servers (external tool connections using the Model Context Protocol) that were added at `local` or `user` scope. On Windows its path is `%USERPROFILE%\.claude.json`, typically `C:\Users\YourName\.claude.json`.

There is a second case to check. If the `CLAUDE_CONFIG_DIR` variable is set in the shell, Claude Code uses the `.claude.json` file inside that directory instead. The administrator should therefore look at that variable first: if it points somewhere, the file is there, and if not, it is in the user's profile folder.